# Threat model worksheet: ways out of a `closed` sandbox

**Scope:** self-hosted Claude Managed Agents on Kubernetes, with `egress.mode: closed` in `cma-values.yaml`. This setting blocks internet access for sandbox pods, where agents' tools run. **Assumption:** a prompt injection can make an agent send data to any address its sandbox reaches.

| Route | How data leaves | Response |
| --- | --- | --- |
| Pings | The network plugin lets pings bypass network policies; kube-router in k3s is one that does | Test with a ping between sandbox pods, and drop echo requests on sandbox nodes if it is answered |
| Cluster DNS | A network policy gives all pods cluster DNS, and lookups carry data | Exclude pods labeled `anthropic.com/role: sandbox` from the policy |
| Your server | Code brings its own key or token for the server and stores data there | Treat as a limit of the mode |

**Does another mode change the picture?** The ping route is independent of mode. With an affected plugin, a ping can carry data to any address under `closed`, `gateway` or `publicInternet`. The DNS exclusion applies to both `closed` and `gateway`.

**What is detected automatically?** Startup checks stop a sandbox from starting if it can connect to an address that should be blocked, and in every mode they test the cluster's API Service and cloud metadata services. They can miss cluster DNS access that a network policy grants. The DNS checks in the release archive's documentation cover that gap and should be run at install and whenever policies change.

**Is the table complete?** It is not. `closed` mode has further limits, listed in the documentation in the release archive. Finish the ping and DNS work, then review those limits, before agents begin real work.